While reviewing a pull request to Anthropic's Python SDK, Kenji finds a tall stack of lines at the top of a file, each pulling a single type from its own deeply nested module. He wants to suggest something tidier.

The CLAUDE.md guide in anthropics/anthropic-sdk-python says to check first whether a parent package already re-exports the names, and if it does, to import them together from there. The `types/` and `types/beta/` packages re-export almost every generated model and param. So instead of lines like

```python
from ...types.beta.beta_stop_reason import BetaStopReason
```

the author writes

```python
from ...types.beta import BetaMessage, BetaStopReason
```

A deep import remains correct in two cases: for a name the parent doesn't export, such as `ParsedBetaMessage`, or when importing the parent would create a cycle. Kenji checks each remaining deep line against those two conditions.